To find out whether Anthropic staff have accessed your organization's data, check the records kept by Access Transparency, which logs such access for all the data it covers. Do not expect entries about a bucket that you own. On Claude Platform (the Claude API), data in customer-owned storage has no Access Transparency record. That is the kind of storage that the beta Enterprise Frontier Safeguards program writes Sealed Safety Data (encrypted prompts, responses and model reasoning) to.